Running the Claude Agent SDK directly on the same server that handles web traffic is the layout chosen by one Anthropic demo. That server uses Node.js and Express, with WebSocket support from the `ws` library. The browser side pairs React with Vite and Tailwind CSS. This stack belongs to Simple Chat App, the minimal chat application kept in `simple-chatapp` within the GitHub repository anthropics/claude-agent-sdk-demos.